**One strong model or a pair of models in Claude Code**

Someone deciding between a single strong model and a main model backed by a stronger consultant has a clear recommendation from Anthropic: use the single strong model. The reason is that Claude Code has been optimized to work without the consultant arrangement, known as the advisor tool, which is deprecated and scheduled to turn off in January 2027. The way to select that one strong model is the `/model` command.